`anthropic_beta_agent` and `anthropic_beta_environment` end differently when `terraform destroy` runs with the Anthropic Terraform provider (beta). The Claude Managed Agents agent is archived rather than deleted, while the environment is deleted. Neither outcome happens until deletion protection, which is on by default, has been turned off by adding `deletion_protection = false` to both blocks and running `terraform apply`.